A developer who wants a Haiku model for a Claude Managed Agents session with async tools (beta), where the agent replies to messages during tool calls, has one listed option: Claude Haiku 5.5. For a Claude 4-generation model there is also a single listed option, Claude Opus 4.8. Either choice works on all three platforms that offer the feature, namely Claude Platform on AWS, the Claude API, and Claude Models on Google Cloud (Anthropic managed).